Halfway through a database refactor, Mei has to leave for her daughter's swimming lesson. The Claude Code session on her laptop already knows the task, and she would like to keep steering it from the poolside bench instead of abandoning it until evening. Her usual workaround is writing herself notes about what to type later.

Remote Control is the Claude Code feature for this. It is the best option for continuing a local session from a phone or another device, and it lets her step away from her desk and keep working from her phone or any browser. Claude Code sessions aren't tied to one surface, so the session she started locally is the one she carries on with. A related but separate route is `claude --cloud` followed by the Claude mobile app, meant for starting a task locally and continuing it on mobile.